Maintaining a client library for the Claude Messages API, an engineer needs the complete list of tool kinds to model for token counting (`POST /v1/messages/count_tokens`).

The type to copy is `MessageCountTokensTool`, a union of 22 tool types. It starts with the custom `Tool` and `ToolBash20250124`. Code execution has four versions: `CodeExecutionTool20250522`, `CodeExecutionTool20250825`, `CodeExecutionTool20260120` and `CodeExecutionTool20260521`. Next come `BrowserToolset20260801`, `MemoryTool20250818` and `ComputerToolset20260801`. The text editor has three versions: `ToolTextEditor20250124`, `ToolTextEditor20250429` and `ToolTextEditor20250728`. Web search also has three: `WebSearchTool20250305`, `WebSearchTool20260209` and `WebSearchTool20260318`. Web fetch has four: `WebFetchTool20250910`, `WebFetchTool20260209`, `WebFetchTool20260309` and `WebFetchTool20260318`. The last three members are `ToolSearchToolBM25_20251119`, `ToolSearchToolRegex20251119` and `WaitTool20261101`. The engineer's library needs one case for each of the 22, since every dated version is a separate member.